**Q: Our team runs Claude Code with nonessential traffic switched off. I assumed that kills the gateway model lookup too, so we'd have to pick between the two. True?**

No, you can have both. Gateway model discovery is the request Claude Code makes at startup to your gateway's `/v1/models` endpoint so it can list those models in the `/model` picker, and it keeps running when nonessential traffic is turned off. The reason is the destination: your own gateway is the only place that request goes. The usual conditions remain. Discovery is off by default and needs `CLAUDE_CODE_ENABLE_GATEWAY_MODEL_DISCOVERY=1`, `ANTHROPIC_BASE_URL` must point at an Anthropic Messages format gateway rather than `api.anthropic.com`, and no `CLAUDE_CODE_USE_*` provider variable can be set.